An IT administrator at a mid-sized firm is keeping an inventory of every add-on that the lawyers use. Before a new legal add-on goes on the list, he wants to write down what it contains and what address it talks to.

The Referent plugin in the Claude marketplace has five included parts. One is a connector, also named Referent, which connects to `mcp.referent.law`; the plugin links Claude to a law firm's Referent workspace over MCP. The other four are skills, each covering one kind of legal work in Referent:

- `billing-prep` assembles and reviews a pre-bill before an invoice goes to a client.
- `matter-brief` gets a user up to speed on a matter.
- `matter-intake` runs new client and new matter intake.
- `time-entry` captures billable time and writes client-ready narratives.

His inventory entry is therefore one connector address and four skill names.